Studying for a finance interview, a student wants to know which share-price ratio to use for a steady retailer, a lender and a loss-making company. These ratios are called equity value multiples, and the initiating-coverage skill's valuation reference in Anthropic's anthropics/financial-services repository (equity-research plugin) describes three of them for trading comparables analysis. P/E (Price/Earnings) is the most widely used, and it fits profitable companies with a stable capital structure, such as consumer and retail businesses. P/B (Price/Book) is good for financial institutions. P/S (Price/Sales) is for unprofitable companies. By that guidance, the student would reach for P/E on the retailer, P/B on the lender and P/S on the company that is losing money.